To follow a single clause, such as indemnity, through a contract's amendments, a user adds the `--provision` flag followed by the clause name:

```
/commercial-legal:amendment-history --provision indemnity
```

Documents can be supplied by listing the base agreement and each amendment as file arguments, or by pasting the agreement and amendment text after the command:

```
/commercial-legal:amendment-history acme-msa.pdf amendment-1.pdf amendment-2.pdf
```

Each of these forms invokes the amendment-history skill, which ships in the commercial-legal plugin of Anthropic's claude-for-legal GitHub repository.